Every night a script at a used-bookshop chain sends new stock to the Claude API, collects a shelf description for each title, and writes the results to a database. The job has been running into opening hours, and a colleague who saw streaming help a chat app suggests turning it on.

As a latency lever, streaming doesn't fit this caller. It improves the wait that people feel more than the total time, and nobody watches these responses arrive. It can be left off the list of proposals altogether. The effort goes into finding where this job's time actually goes, beginning with its timing logs and its code, both free to read. A long prompt read again on every call would point to prompt caching, and long descriptions would point to an output shape or structured outputs, with a check that the shape doesn't cut needed content.